An auction house doesn't want Claude placing bids on a partner site, and its developer proposes forbidding just the `/bid` path while leaving the rest open.

With block entries in the Claude Tag API (beta, Claude Enterprise organizations only), blocking the entire host is the better choice whenever it's possible. Limiting a block to some methods or paths has two weaknesses. The service might expose bidding through another method or path, so the block is less dependable. Agent Proxy also decrypts requests to the remainder of the host, which breaks client certificates and certificate pinning and can make some tools fail.

A block entry defaults to every port, method and path, so this body for a Bundle's `POST /domains` endpoint covers the whole host:

```json
{
  "match": {"hosts": ["api.example.com"]},
  "action": {"type": "block"}
}
```